**I heard you always have to create your own GitHub App before Claude can use GitHub's remote MCP server. True?**

It depends on the URL you enter in Claude's **Add custom connector** dialog. With the base URL of GitHub's Model Context Protocol (MCP) server, you don't register an OAuth client, because people sign in through a client that Anthropic has already registered with GitHub:

```
https://api.githubcopilot.com/mcp/
```

A toolset or read-only URL is different. An address such as `https://api.githubcopilot.com/mcp/x/issues`, or a GitHub MCP server URL ending in `/readonly`, needs a GitHub App that you register yourself. You enter that App in the dialog with both its client ID and its client secret.